Coding and general-purpose assistants are both typical promptable offerings on Claude Platform, where the promptable or non-promptable classification depends on what end customers can do. With a coding assistant, end customers describe any feature, fix, or script and receive code and explanations. With a general-purpose assistant, they ask anything and receive Claude's answers as written. An assistant built for one profession is included in the general-purpose case.